**How to follow up a `deployment_run.*` webhook event in Claude Managed Agents**

Scheduled deployments in Managed Agents (beta) are resources with `depl_` IDs that run an agent on a repeating cron schedule, creating a session per firing. An application that receives `deployment_run.*` webhook events can use them to find out how a given trigger went.

1. **Take the run ID from the event.** It is in `data.deployment_run_id`. It identifies a `deployment_run` record, and such IDs start with `drun_`.

2. **Fetch the record.** Use GetDeploymentRun, with the `anthropic-beta: managed-agents-2026-04-01` header:

   ```
   GET /v1/deployment_runs/{deployment_run_id}
   ```

   The SDK method is `client.beta.deployment_runs.retrieve` in Python and `client.beta.deploymentRuns.retrieve` in TypeScript, and the SDK sets the beta header for you.

3. **Branch on the outcome.** A run record carries either a `session_id` or an `error.type`. With a `session_id`, the session was created and you can go on to work with it. With an `error.type`, the trigger attempt failed.

4. **Report failures by type.** Examples of the value are `agent_archived_error`, `environment_archived_error`, `session_rate_limited_error` and `vault_not_found_error`. Include the raw string in your alert, so that a type outside these four still reaches someone.

5. **Check how the run was triggered before calling it a schedule problem.** Records are written for manual attempts as well as scheduled ones. A manual run comes from `POST /v1/deployments/{deployment_id}/run`, starts immediately with `trigger_context.type: "manual"`, and is possible even on a paused deployment.